**Maturity and reach are separate questions**

Whether a Claude feature is in beta says nothing about how many platforms carry it. A planner has to ask both questions across the first-party Claude API, Claude Platform on AWS, Amazon Bedrock, Google Cloud Vertex AI and Microsoft Foundry.

| Feature | Status | Where it runs |
|---|---|---|
| Message Batches, Models API, `inference_geo` | GA | Claude API, Claude Platform on AWS |
| Advisor tool | beta | Claude API, Claude Platform on AWS |
| Self-hosted sandboxes | beta | Claude API, Claude Platform on AWS |
| OpenTelemetry API spans | beta | Claude API, Claude Platform on AWS |
| MCP connector | beta | Claude API, Claude Platform on AWS, Foundry |
| OpenTelemetry SDK spans | beta | All five |

The first row shows generally available (GA) features with narrow reach: Bedrock, Vertex AI and Foundry support no Message Batches, no Models API and no `inference_geo` data residency parameter. The last row shows the reverse, a beta that runs everywhere. SDK spans are emitted in the application by the SDKs. API spans cover the Messages API and Managed Agents and go to destinations, which are added through the Admin API or the Console. On Claude Platform on AWS they are added through the Console or through Amazon's gateway with SigV4 and IAM.

The MCP connector sits between these cases, missing only from Bedrock and Vertex AI.

Presence on a platform can also come with limits. For self-hosted sandboxes on Claude Platform on AWS, Console environment keys do not work, and the worker uses IAM/SigV4 or an AWS-Console API key plus `AnthropicSelfHostedEnvironmentAccess`. Sessions on self-hosted environments there cannot attach memory stores, and `GET /v1/environments/{id}/work` is unsupported while the other work endpoints are fine.